**Code review: a format prompt for a Python MCP server**

An MCP (Model Context Protocol) prompt is a pre-built instruction template that a server provides to clients. The submitted file defines `mcp` and has `Field` in scope, but imports nothing for prompts:

```python
@mcp.prompt(name="format")
def format_document(
    doc_id: str = Field(description="Id of the document to format")
) -> list[base.Message]:
    prompt = "Reformat document {doc_id} with markdown syntax."
    return [base.UserMessage(prompt)]
```

**Missing import.** Both `base.Message` in the return type and `base.UserMessage` around the text come from `base`. Add `from mcp.server.fastmcp.prompts import base`.

**Decorator.** Using `@mcp.prompt` is right, and it resembles the decorator pattern for tools and resources. Pass a description along with the name: `@mcp.prompt(name="format", description="Rewrites the contents of the document in Markdown format.")`.

**Interpolation.** The string has no `f` prefix, so the literal text `{doc_id}` would appear in the message. Make it an f-string. I suggest setting the value inside XML-style `<document_id>` tags as well.

**Tool direction.** Nothing tells Claude how to apply the changes. Prompt text can name a tool, so point it at `edit_document`:

```python
    prompt = f"""
Your goal is to reformat a document to be written with markdown syntax.
The id of the document you need to reformat is:
<document_id>
{doc_id}
</document_id>
Use the 'edit_document' tool to edit the document.
"""
```

**Return value.** No change is needed. The returned list of messages is sent directly to Claude. One user message is enough here, and the list can hold multiple user and assistant messages if this prompt later needs a more complex conversation flow.